What changed in the configuration, what was denied, when the circuit breaker tripped, and which requests passed without inspection for lack of a verdict are all questions a Claude Enterprise organization can answer about Inference hooks. For denials there is an extra aid: identifiers on each record link it to the matching entry in your own system. Uninspected requests are logged only in **Allow the request** mode with **Enforce verdicts** on. All of this history lives in the organization's Activity Feed.